# Recording, Streaming and Transcription Helpers Compared (Zoom Video SDK for Linux)

The singleton-hierarchy guide in the partner-built Zoom plugin's video-sdk skill (GitHub repository anthropics/knowledge-work-plugins) describes three feature helpers that check permission before starting. Each helper comes from `video_sdk_obj`, the `IZoomVideoSDK` singleton, and each reports back through a callback that the application implements in its delegate, the object that receives SDK events.

| | Recording | Live stream | Live transcription |
|---|---|---|---|
| Purpose | Cloud recording | RTMP live streaming | Real-time speech-to-text |
| Interface | `IZoomVideoSDKRecordingHelper` | `IZoomVideoSDKLiveStreamHelper` | `IZoomVideoSDKLiveTranscriptionHelper` |
| Getter | `getRecordingHelper()` | `getLiveStreamHelper()` | `getLiveTranscriptionHelper()` |
| Permission check | `canStartRecording()` | `canStartLiveStream()` | `canStartLiveTranscription()` |
| Start | `startCloudRecording()` | `startLiveStream()` | `startLiveTranscription()` |
| Stop | `stopCloudRecording()` | `stopLiveStream()` | `stopLiveTranscription()` |
| Delegate callback | `onCloudRecordingStatus()` | `onLiveStreamStatusChanged()` | `onLiveTranscriptionMsgInfoReceived()` |

The permission checks differ in return type. Recording and streaming return a `ZoomVideoSDKErrors` value, which should equal `ZoomVideoSDKErrors_Success` before the start call. The transcription check returns a plain `bool`.

Each helper also has methods of its own. Recording offers `pauseCloudRecording()` and `resumeCloudRecording()`, and `isCloudRecording()` reports its status. Streaming status comes from `isInLiveStreamingMode()`, and the start call takes three arguments: the RTMP URL, the stream key and the broadcast URL. Transcription has a spoken-language setting. `getAvailableSpokenLanguages()` returns an `IVideoSDKVector<ILiveTranscriptionLanguage*>*`, and the ID that one entry returns from `getLTTLanguageID()` is passed to `setSpokenLanguage()`.

```cpp
IZoomVideoSDKLiveStreamHelper* stream = video_sdk_obj->getLiveStreamHelper();
ZoomVideoSDKErrors canStream = stream->canStartLiveStream();
if (canStream == ZoomVideoSDKErrors_Success) {
    stream->startLiveStream("rtmp://...", "stream-key", "broadcast-url");
}

IZoomVideoSDKLiveTranscriptionHelper* trans = video_sdk_obj->getLiveTranscriptionHelper();
bool canStart = trans->canStartLiveTranscription();
if (canStart) {
    trans->startLiveTranscription();
}
```